**From traffic type to Anthropic source range**

Webhooks, inference hooks, connectors, Git host requests, encryption key services, identity federation, Claude Tag's connected services and OpenTelemetry trace deliveries arrive from Anthropic on `160.79.104.0/21` or `153.61.216.0/21`. File downloads arrive on `160.79.104.0/21` or `153.61.208.0/21`. Some kinds of traffic aren't in this breakdown, and trace deliveries on Claude Platform on AWS are an exception: their addresses are different and can change. The two `153.61` ranges together form Anthropic's outbound range `153.61.208.0/20`.